The founder of a fitness coaching app wants to promote her new engineering lead to admin from the terminal. She is working from a café today and is unsure which credential will be accepted.

In a Claude Console organization, only some credentials can manage admins through the Admin API. Managing admins means inviting an admin, giving a member the admin role, or changing or removing an admin. An access token obtained by signing in with the `ant` CLI qualifies, provided the person signing in is an admin. The founder is one, so her token can send the role change:

```
POST /v1/organizations/users/{user_id}
```

Location can still matter. When IP allowlisting is on for the organization, the token has to be used from an address on the list. If the café's address isn't listed, she should send the request from a network that is.